The same request to `claude-fable-5-2` works from a developer's side project but fails from her employer's Claude API organization, where she is building a meeting-room booking assistant. The employer is on a legacy zero data retention (Legacy ZDR) arrangement.

Retention explains the gap. Claude Fable 5.2 and Claude Mythos 5.2 are designated Covered Models and require 30-day data retention, as Claude Fable 5.1 and Claude Mythos 5.1 do. On the Claude API, a request from an organization or workspace without 30-day retention fails. Under Legacy ZDR, the models aren't available unless Anthropic expressly authorizes it.

Her employer has two paths: contact its Anthropic account team, or configure retention for individual workspaces, such as the one the booking assistant uses. For platforms other than the Claude API, the model-specific data retention requirements give the details per platform.